A founder of a language-learning startup has a dozen feature ideas and wants one comparable number for each, so that wide-reaching, cheap work ranks above narrow, costly work.

The roadmap-update skill of Anthropic's Product Management plugin offers the RICE score, named for its four dimensions:

```
RICE = (Reach x Impact x Confidence) / Effort
```

Reach is how many users or customers the initiative will affect in a given time period, and the skill asks for a concrete number such as "500 users per quarter". Impact is how much it moves the needle for each person reached, and Confidence is how sure the team is of the reach and impact estimates. Effort is counted in person-months and must include engineering, design and any other functions, so the founder adds her designer's time to her developers'. Because Effort is the divisor, more person-months lower the score.